How much reasoning Claude Code applies is adjustable from inside a session. You can choose a level between `low` and `xhigh`, go up to `max`, or select `auto`; a choice of `max` holds for the current session only. The command for this is `/effort`, and giving it the argument `status` prints the level now in use. Non-interactive runs with `-p` can use it too, starting with Claude Code v2.1.205.

```
/effort max
```